**My settings.json proxy URL is definitely correct, but the Claude Desktop SSH session says "The proxy setting isn't a valid URL". What am I missing?**

Another file on your Linux remote machine may set the same variable, and its value can take precedence over the one in `settings.json`. The same cause can explain a session that keeps failing after you add proxy or CA certificate variables there.

From a terminal on your computer, list the remote environment, using your own host in place of `devbox`:

```bash
ssh devbox env
```

If a proxy or CA variable appears, change it in the remote file that sets it, such as `~/.zshenv`, `/etc/environment` or `~/.bashrc`. Sessions get the new value after you quit Desktop and end its remote helper program's processes, which interrupts running tasks.